A bookkeeper in Lisbon wants a Managed Agents deployment to run at a set hour by the clock on her office wall. Her nephew, who is setting it up, wonders what format the timing takes and which clock it follows.

The Claude API's beta Deployments API uses a 5-field POSIX cron schedule. The params type, `BetaManagedAgentsCronScheduleParams`, applies literal wall-clock matching in the configured timezone: the cron fields are matched against the local clock time of whichever timezone is configured. The nephew writes a five-field cron expression with her chosen hour and configures her timezone, with no need to convert the hour himself.

The companion type, `BetaManagedAgentsCronSchedule`, is the same 5-field POSIX cron schedule with computed runtime timestamps included.